**Headers accepted by Stop Work**

`anthropic-version`, `anthropic-beta` and `anthropic-workspace-id` are the optional headers of the Claude API's beta Stop Work endpoint, which stops a work item in a self-hosted environment. `anthropic-version` is a string, `anthropic-beta` is an array of beta values, and `anthropic-workspace-id` is a string. Anthropic's example requests for this endpoint fill in the first two as follows:

```bash
-H 'anthropic-version: 2026-10-21' \
-H 'anthropic-beta: managed-agents-2026-04-01'
```